# Credential renewal in Claude Desktop SSH remote sessions

Credential renewal lets a long turn in an SSH remote session survive an expired token, but Claude Desktop must be connected, so the user keeps the device awake. The app renews the credential when the provider or gateway answers with HTTP 401, or on Amazon Bedrock with its expired-token 403. While Claude Desktop is disconnected, the Claude Code engine on the host relies on the credential it already holds: model requests continue while that credential is accepted, and the turn fails with an authentication error once it is refused.